**Local results and shorter pages for a solar installer**

A solar-installation company's research agent looks up panel datasheets online. A helper function adds the same web settings to every Messages API request: manufacturer sites to allow, a forum to avoid, a cap on page content, and the company's region.

Claude Managed Agents (beta, header `managed-agents-2026-04-01`) lets the developer retire that helper. The fields keep their names: `allowed_domains`, `blocked_domains`, `max_content_tokens` and `user_location`. What changes is their location. They are set a single time on the `web_search` and `web_fetch` entries of the `configs` array of the agent toolset (`agent_toolset_20260401`, the built-in tools declared on the agent), rather than on each request. In C# and Go the array is spelled `Configs`.

Three fields from the Messages API web tools cannot be placed there: `max_uses`, `citations` and `cache_control` are not available in Managed Agents.